Late in a very long session, a code review tool displays a blank answer. The raw response shows that Claude began reasoning about the pull request and stopped partway, with no reply following.

This pattern fits a full context window, the space that holds the conversation history together with the output being generated. In the Claude API, thinking tokens count toward that limit, and in a new turn the thinking block comes before the text response. If the conversation hits the limit while Claude is still thinking, the output can be truncated there, and the turn ends with no text response at all.

The tool should handle turns that contain thinking but no text. To stay clear of the limit, the developer can estimate requests with the token counting API or adopt server-side compaction, which summarizes earlier conversation and is in beta for Claude 4.6 and later models and Claude Mythos Preview.